**Worked Example: A Developer Starts Using anthropics/claude-ai-mcp**

Suppose a developer maintains an MCP (Model Context Protocol) server that is connected to Claude.ai. She wants to hear about changes to the integration without receiving much else, so she visits anthropics/claude-ai-mcp, the GitHub repository for MCP integration in Claude.ai.

Her first task is the low-noise subscription, which delivers announcements only. She goes to the repository's Discussions and selects the category named Announcements. Any message in the list will do, so she opens one and clicks Subscribe.

From then on she is notified of security updates, of breaking changes and deprecations, and of new MCP capabilities. Notices about session behavior changes reach her as well. So do protocol changes, a group that includes SSE deprecation and Streamable HTTP updates.

A teammate asks which terms apply to the repository. She checks its license statement and finds that use is subject to Anthropic's Commercial Terms of Service.

Later the same teammate runs into a problem in Claude.ai that involves no MCP server at all, and he proposes to raise it in the repository. The developer tells him that anthropics/claude-ai-mcp does not cover general Claude.ai issues of the non-MCP kind. The repository directs those to support.anthropic.com, so he takes his problem there.